**Q: Which exception goes with which status code in the Anthropic SDK? Python today, TypeScript next sprint.**

You only need to learn one list, since both SDKs use the same class names for Claude API errors. Python exposes them as `anthropic.*` and TypeScript as `Anthropic.*`.

- 400: `BadRequestError`
- 401: `AuthenticationError`
- 403: `PermissionDeniedError`
- 404: `NotFoundError`
- 422: `UnprocessableEntityError`
- 429: `RateLimitError`
- 500 and above: `InternalServerError`
- Network failure: `APIConnectionError`

A mistyped model ID, which returns a 404, therefore raises `anthropic.NotFoundError` in Python and `Anthropic.NotFoundError` in TypeScript. Because `InternalServerError` covers every status of 500 or higher, the 529 that the API sends when it is temporarily overloaded falls under that class as well.